**`/policy-redraft` and the gap tracker**

`/policy-redraft`, a skill in the regulatory-legal plugin of Anthropic's claude-for-legal repository, leaves the gap tracker unchanged. It doesn't mark the gap closed, doesn't mark it in-progress and doesn't touch the `notified` field. Anyone who wants a paper trail relies on a separate step: once the redraft is applied and approved, the policy owner or the user can update the gap entry with a resolution note using:

```
/regulatory-legal:gaps --close
```